**What do I need installed before Claude Code can check my spelling? I switch between a Mac and a Windows laptop.**

You need one of three spell-checking programs, aspell, hunspell, or ispell, installed and on your `PATH`. Claude Code looks for them in that order and runs the first one it finds. The rule is the same on every platform, and on Windows a `.cmd` shim installed by a package manager counts.

Confirm that the program is reachable by running the matching command in your terminal:

```bash
aspell --version
hunspell --version
ispell -v
```

Installing a checker doesn't switch the feature on. Spell checking of the prompt input is off by default and has to be enabled with the `spellcheck` setting.